**Q: I assumed my weekly Claude limit starts counting from my first message of the week, or maybe from the day we subscribed. On our Team plan the reset doesn't seem to match either. What's going on?**

Neither event sets the clock. On the Claude Team plan, weekly limits reset at a fixed time each week that is assigned to your account, and this holds for Standard and Premium seats alike. The reset day and time stay put no matter when you begin using Claude or when the subscription started. Each cycle gives you the full weekly allowance. To find out exactly when your next reset happens, open Settings > Usage.